A DevOps engineer at a small media company has written a script that should be consulted before Claude Code runs any shell command, and needs to wire it in.

Anthropic's AI-native SDLC playbook (August 21, 2026) shows this for its example release gate. It registers a `PreToolUse` hook, a script that runs before Claude acts, in `.claude/settings.json`, with matcher `"Bash"` and type `"command"`:

```json
{
    "hooks": {
      "PreToolUse": [
        {
          "matcher": "Bash",
          "hooks": [
            { "type": "command",
              "command": "\"${CLAUDE_PROJECT_DIR}\"/.claude/hooks/production-gate.sh" }
          ]
        }
      ]
    }
}
```

The script must be made executable:

```bash
chmod +x .claude/hooks/production-gate.sh
```

The playbook attaches two warnings. Because this gate only checks Bash commands, deploy tools that Claude calls over MCP need a gate of their own. A hook in project settings also doesn't run if Claude starts in a subfolder, so a gate that must always hold goes in managed settings.